**Meeting minutes: classifying the Claude features in our accounting product**

**Purpose.** Decide how our Claude features are classified before we offer end customers (our own customers) Enterprise Frontier Safeguards (EFS) on Claude Platform, or zero data retention (ZDR) on the certain models where it applies.

**1. The principle.** In a promptable offering, end customers have something near general API access and choose what Claude does. In a non-promptable offering, the product makes that choice by reliably limiting the instructions, the output, or both.

**2. One label or two?** The product lead proposed one label for the whole app. Rejected. A product that uses Claude in several ways classifies each offering separately. We have two: a fixed monthly recap and an open chat.

**3. The chat.** An engineer argued that the chat handles tax topics only. Covering one field doesn't settle the matter. Users ask in their own words and see Claude's answers as written, so the chat is promptable. Sharing an app with the recap doesn't change that.

**4. The recap.** Recorded as non-promptable: we write the instructions, and the product enforces this. With EFS on Claude Platform we can serve all of the recap's end customers. Only those who store their own safety data and review their own Safety Cases have to be eligible. For ZDR, we need our Anthropic account team to tell us how the eligibility check applies.

**5. Roadmap.** Two planned items require classifying again before they are made:

- Letting users revise or lengthen a recap by prompting
- Showing Claude's output on a dashboard that now displays only our own data

**Actions.** The product lead contacts the account team about ZDR. Engineering holds both roadmap items until classification is redone.